# Briefing: chat, commands, transcription and shared content events in the Zoom Video SDK for Linux

**Subject.** This briefing covers several callback groups on `IZoomVideoSDKDelegate`, the C++ interface through which the Zoom Video SDK for Linux reports session events, as listed in the API reference of the partner-built Zoom plugin (`anthropics/knowledge-work-plugins`).

**Chat.** Three callbacks share a first argument, `IZoomVideoSDKChatHelper*`. For a new message, `onChatNewMessageNotify` follows it with an `IZoomVideoSDKChatMessage*`. For a deleted message, `onChatMsgDeleteNotification` follows it with `const zchar_t* msgID` and `ZoomVideoSDKChatMessageDeleteType deleteBy`. For a privilege change, `onChatPrivilegeChanged` follows it with a `ZoomVideoSDKChatPrivilegeType`.

**Command channel.** Two callbacks make up this group:

```cpp
virtual void onCommandReceived(IZoomVideoSDKUser* sender, const zchar_t* strCmd) = 0;
virtual void onCommandChannelConnectResult(bool isSuccess) = 0;
```

**Live transcription.** The group has five members: `onLiveTranscriptionStatus`, `onLiveTranscriptionMsgReceived`, `onLiveTranscriptionMsgInfoReceived`, `onOriginalLanguageMsgReceived` and `onLiveTranscriptionMsgError`. The second delivers `const zchar_t* ltMsg`, the user and a `ZoomVideoSDKLiveTranscriptionOperationType`. The third and fourth each deliver an `ILiveTranscriptionMessageInfo*`. The error callback names the spoken and transcript languages as `ILiveTranscriptionLanguage*`.

**File transfer.** `onSendFileStatus` takes an `IZoomVideoSDKSendFile*` and `onReceiveFileStatus` takes an `IZoomVideoSDKReceiveFile*`. Each adds a `const FileTransferStatus&`.

**Canvas, annotation and alpha channel.** `onVideoCanvasSubscribeFail` and `onShareCanvasSubscribeFail` both supply a `ZoomVideoSDKSubscribeFailReason`, the user and a `void* handle`. Annotation events come through `onAnnotationHelperCleanUp`, `onAnnotationPrivilegeChange` and `onAnnotationHelperActived`, the last spelled exactly that way. The alpha channel callback is `onVideoAlphaChannelStatusChanged(bool isAlphaModeOn)`.